**Explaining why a file has no classification to show**

A university IT team runs a weekly report on files that staff upload to Claude Enterprise. Photos, huge PDFs, and password-protected workbooks all land in one bucket called "none", and readers keep asking what it means.

The Compliance API separates these cases. It reports Microsoft Purview sensitivity labels (MIP labels, in beta for Claude Enterprise organizations), and `purview_sensitivity_labels.type` says whether Anthropic read them. Besides `found`, the values are:

| `type` | Meaning |
| --- | --- |
| `unreadable` | Anthropic couldn't read a label, for example from a damaged, password-protected, or older-format Office file. |
| `not_applicable` | Anthropic doesn't read labels from this kind of file, such as an image. |
| `not_checked` | The labels weren't read, as with files over 30 MiB, or the read didn't finish. |

The report can use one bucket per value. Its default branch should treat any `type` other than these three and `found` as `not_checked`.